A nightly catalog-tagging job at an online furniture store runs for hours. To avoid refreshing credentials, a developer gave the job's identity token a very long lifetime, and now Anthropic refuses it when the job tries to get Claude API access.

The cause is a lifetime check in Workload Identity Federation. Anthropic's token-exchange endpoint rejects any identity token whose lifetime exceeds the maximum configured on the federation issuer, the registered record of who signs the tokens. That maximum is 1 hour by default. The check covers every SPIFFE implementation, commercial ones as well as the open-source SPIRE.

In SPIRE, the developer checks two places. The server setting `default_jwt_svid_ttl` sets the default lifetime of JWT-SVIDs, SPIFFE's signed tokens, and a registration entry can override it. Both must stay at or below the issuer's maximum. For a long job, the spiffe-helper sidecar refetches the token before it expires.